**Q: Why does an IP plugin want to know what my company sells? And do I have to write out a whole description?**

The cold-start interview of the ip-legal plugin (Anthropic's claude-for-legal repository) calls this "the single most important context," since a SaaS vendor, a hardware distributor and a services firm have completely different playbooks. The question opens Part 1, the practice-area mix, which is budgeted at 1-2 minutes.

Typing it out is optional. You can paste a link to the company website, the "about" page, the Wikipedia article or the latest 10-K, and Claude extracts what it needs. One sentence also works: what you sell, to whom, and how (direct sales, channel, marketplace or subscription). A private-practice firm answers for the clients it does most of its IP work for.